A home-brewing assistant built on Claude has its eval split in two: train cases, whose transcripts are read while tuning, and test cases, used to judge the result. The developer senses the tuning has stalled but isn't sure which half should tell him so.

In the `/claude-api hillclimb` loop, each half has a role. The signal to stop editing content comes from the test score: two or three consecutive rounds in which it hasn't cleared the noise band (the range that run-to-run variation could explain), despite changes that should have helped. The response is one round spent categorizing instead of editing, and that round looks at the train split. A fresh analyzer subagent reads every remaining train failure and assigns a root cause: artifact gap, grader disagreement, harness/infra, structural, or variance. The follow-up work is then dispatched per bucket.